**Older Windows and Linux devices can lose settings**

Inference provider keys, bootstrap keys, and other settings can be switched off on Windows and Linux devices that run a Claude Desktop version older than 5.1231.0 and receive a certain key in a profile or policy. The prevention is a matter of order: bring all devices to 5.1231.0 or later first, and push the profile or policy afterward. The key that causes this on old versions is `remoteFileDownloads`, which selects the files that users may download from an SSH host or a Code session in WSL.